# A conversation about who reviews Safety Cases

*Two engineers are preparing a workspace for Enterprise Frontier Safeguards (EFS, in beta) with their own Google Cloud Storage bucket.*

**Ines:** After we move, does Anthropic still look at Safety Cases?

**Tobias:** No. Anthropic Human Review is always off with EFS, so that job passes to us.

**Ines:** Does it switch off by itself?

**Tobias:** In the Claude Console, saving the workspace does it, though it can take up to 2 hours. With the Admin API, the attach isn't enough. The same request has to set `inference_data_privacy.human_review` to `{"type": "disabled"}`.

**Ines:** What if the request gets refused over that?

**Tobias:** Read `error.details.error_code`. For `human_review_on_with_external_storage`, we set `human_review` to type `disabled` in that same request. For `approval_required`, we need Anthropic's approval to turn the review off. With `workspace_policy_violation`, our own organization's policy is what refuses. It might require Anthropic Human Review, for instance, and we change the policy before anything else.

**Ines:** Say I use the Console. How do I know that my save worked?

**Tobias:** Open the Workspaces page and look at the workspace's side panel. **Case review by** should read **My organization**.

**Ines:** And if it reads something else?

**Tobias:** Open the workspace on the Data retention page and click **Save** once more, even with no edits. If you can't, or the value still isn't **My organization**, we contact our Anthropic account team and hold back real traffic until then.